During a code review at a public library, someone notices that the catalogue-cleanup service uploads spreadsheets through `client.files` but lists an agent session's results through `client.beta.files`. The reviewer asks whether mixing the two is a mistake.

It is valid. For Claude Managed Agents (beta), listing one session's files means filtering by `scope_id`, which requires the `managed-agents-2026-04-01` header. The list call goes through the `beta` namespace only so that it can pass that header. In TypeScript:

```ts
client.beta.files.list({
  scope_id: session.id,
  betas: ["managed-agents-2026-04-01"],
})
```

The namespace does not supply the header by itself, so the `betas` entry has to stay. Upload and download work on `client.files` as well as on `client.beta.files`, which means the library's upload code can remain as it is. Typing for `scope_id` needs `@anthropic-ai/sdk` 0.88.0 or newer.